**Q: My prompt worked perfectly when I ran it through Claude. One clean run should be enough to ship, right?**

It shouldn't be treated as enough. Testing a prompt once and deciding that it is good enough carries a significant risk that it breaks in production. A single run shows only how the prompt handled the one input you chose, and the failure comes when users provide inputs you didn't expect. Of the usual ways to test a freshly drafted Claude prompt, this is the weakest: even a few tests with some tweaks is better. For real confidence, run the prompt through an evaluation pipeline that scores it, then improve it using those scores.